How does a reference design become an agent wired to your catalog, cart, or inventory services? With Claude for commerce, Anthropic's open-source blueprint for shopping and merchant agents, one route is to let Claude Code do the building. You clone the repository, and a tool included with the blueprint treats that clone as the reference while it builds against your systems. That tool is the Claude for commerce Claude Code plugin, and the repository README describes how to install it.